`IZoomVideoSDKSubSessionHelper` and `IZoomVideoSDKSubSessionManager` are the subsession helper and the subsession manager of the Zoom Video SDK for Linux. The Linux API reference in the Zoom plugin for Claude lists both in its Helpers table. A separate Subsessions table adds four more classes: `ISubSessionKit` (subsession kit), `ISubSessionUser` (subsession user), `ISubSessionUserHelpRequestHandler` (help request handler) and `IZoomVideoSDKSubSessionParticipant` (subsession participant).